A library maintainer notices that her Claude Code helper agent sometimes declares itself done before running the test suite. Each time, she has to spot the gap and ask Claude to send it back.

A `SubagentStop` hook can keep the subagent running. It fires when a subagent has finished responding, and it offers two ways to continue the work, as Stop hooks do. The first is to return `decision: "block"` with a `reason`:

```json
{
  "decision": "block",
  "reason": "Run the test suite and report the results before finishing"
}
```

The second is to return `additionalContext` inside `hookSpecificOutput`, with `hookEventName` set to `"SubagentStop"`:

```json
{
  "hookSpecificOutput": {
    "hookEventName": "SubagentStop",
    "additionalContext": "Run the test suite and report the results before finishing"
  }
}
```

In both cases the subagent receives the text. Her script returns one of these only when its check finds that the tests haven't run.